**Q: I'm new to the privacy-legal plugin. What does the remediation plan from its reg-gap-analysis skill look like?**

The plan from this claude-for-legal skill states the regulation's effective date and when enforcement begins, then has four parts:

- **Must-do before enforcement:** a table with the columns Gap, Fix, Owner, Due and Status.
- **Should-do (lower risk, not blocking):** the same table.
- **Already compliant:** requirements with no gap, useful for the "we're mostly fine" message.
- **Accepted gaps:** gaps that are risk-accepted and not being fixed, if any, with documented rationale and who accepted the risk.

The plan is prefixed with the work-product header from the `## Outputs` section of the plugin's config file, `~/.claude/plugins/config/claude-for-legal/privacy-legal/CLAUDE.md`. That header differs by user role.